`POST /v1/agents/{agent_id}/archive` archives an agent on Claude Models on Google Cloud (Anthropic managed). No delete operation exists for agents, so this route is the way to retire one. Google Cloud IAM authorizes the call with `agents.archive`, a permission included in the predefined roles `roles/claude.user` and `roles/claude.admin`. `roles/claude.viewer` does not have it, and Google Cloud answers a caller who lacks the permission with an HTTP 403 error.